**What are Workato "Genies," and could they already work as MCP servers?**

Genies are Workato's own AI agents. In Anthropic's case study on Workato, their MCP support was a roadmap item, part of the company's plans to expand how Claude and other AI agents interact with its platform. The plan had two directions: Genies would be able to consume MCP servers, the connections agents use to reach business systems, and Genies would also be exposed as MCP servers themselves. The intended result was composable architectures, in which specialized agents serve as building blocks for complex workflows.